**Q: I added our plugin marketplace to Claude Desktop on 3P and expected the plugins to land on everyone's machine. They didn't install. What did I miss?**

Probably `installationPreference`, the entry field that sets how the marketplace's plugins reach users. Its default is `"available"`, in which users install the plugins that they want. The four values are:

- `"available"`: users choose what to install.
- `"auto_install"`: every plugin installs automatically.
- `"required"`: every plugin installs automatically, and users can't uninstall or disable it.
- `"by_plugin"`: each plugin has its own level. This requires Claude Desktop 20.3155.0 or later.

If you already set `"auto_install"` or `"required"`, check for a pin (a full commit SHA in `ref`, or `manifestSha256`). Some marketplaces, such as a public GitHub repository, behave as `"available"` without one.